For a quarterly board deck, a developer at a meal-planning app wants Claude cost from July through September and writes one query covering all three months.

A request to the Usage and Cost Analytics API (beta) can span at most 31 days, so the quarter takes several calls. Dropping `ending_at` doesn't widen the range: it defaults to 31 days after `starting_at` or the current time, whichever is earlier. One call per month works in the Python SDK, since `ending_at` is exclusive:

```python
client = anthropic.Anthropic()

bounds = ["2026-07-01T00:00:00Z", "2026-08-01T00:00:00Z",
          "2026-09-01T00:00:00Z", "2026-10-01T00:00:00Z"]

for start, end in zip(bounds, bounds[1:]):
    for row in client.beta.organization.analytics.cost.list(
        starting_at=start, ending_at=end
    ):
        print(start, row.cost.amount)
```

Each printed amount is in cents. Requests that group by claude.ai project or project tag have their own limits on the range, the time bucket, and `ending_at`.